**Q: Honestly, I'd love a tool that just makes the call so I can get the letter out the door. Why is Anthropic's cease-and-desist skill written to keep raising doubts instead?**

The `/ip-legal:cease-desist` skill in the claude-for-legal repository gives its reason in one sentence: "Sending a C&D on an assumption is a one-way door; surfacing doubt is a two-way door." In other words, a cease-and-desist letter that has gone out on an assumption cannot be taken back, while a flagged doubt leaves both paths open. That is the skill's justification for telling Claude, when it is uncertain about matters such as infringement or whether sending is safe, to flag the question for attorney review, show the factors on both sides, and note the uncertainty.